A solo in-house litigator runs a timeline without any legal research tool reachable, and the work includes computing a discovery cutoff and citing a rule. He expects a large warning across the top of the document and is puzzled not to see one.

The `/chronology` skill in Anthropic's litigation-legal plugin puts that disclosure elsewhere. When no research connector is reachable and the skill is computing deadlines or citing rules, it tells Claude to record this in the **Sources:** line of the reviewer note and not to emit a standalone banner. The reviewer note is defined under `## Outputs` in the plugin's CLAUDE.md configuration file. He should look at that **Sources:** line. The individual deadlines and rule citations still carry their own provenance tags, such as `[model knowledge — verify]`.